**Q: Deleting a Managed Agents session via the Claude API. How do I say which one? JSON body?**

It goes in the URL. The beta Delete Session endpoint, `DELETE /v1/sessions/{session_id}`, has exactly one path parameter: `session_id`, a string naming the session to remove. For a session whose ID is `sesn_011CZkZAtmR3yMPDzynEDxu7`, the target on the Claude API would be:

```
DELETE https://api.anthropic.com/v1/sessions/sesn_011CZkZAtmR3yMPDzynEDxu7
```

Anthropic's curl examples for this call send no request body at all, only the path and headers. Since the deletion is permanent, make sure the string you substitute is the right ID.